**If I typo an MCP tool name in my agent's config, the API will reject it with a 400, yes? I've been relying on that as validation.**

Don't rely on it. In Claude Managed Agents on Amazon Bedrock (beta), a name in an MCP toolset's `configs` (its per-tool settings) that matches no tool produces no error at all.

Two things can go wrong silently. A tool that you intended to disable can remain enabled. And when the toolset's policy is `auto` or `always_allow`, a call that you wanted held for approval can run without any. Check each name yourself against the AgentCore Gateway's tool list, where names take the form `<target>___<tool>` with three underscores, as in `tickets___search_tickets`.